The Files API of the Anthropic API, which lets a developer upload a file once and refer to it by file ID, is particularly useful in two situations. The first is when the same file is referenced multiple times. The second is when a file is large enough that including it in every request as inline base64 data would be cumbersome.